**`tool_choice` and the other parameters in Ring 1's Python request**

`tool_choice={"type": "auto", "disable_parallel_tool_use": True}` is one of five parameters in the single-tool-call example (Ring 1) of the Claude Platform tutorial "Build a tool-using agent." The others are `model`, `max_tokens`, `tools` (the tool definitions) and `messages`:

```python
response = client.messages.create(
    model="claude-opus-5-6",
    max_tokens=1024,
    tools=tools,
    tool_choice={"type": "auto", "disable_parallel_tool_use": True},
    messages=[{
        "role": "user",
        "content": "Schedule a 30-minute sync with alice@example.com and bob@example.com on Monday, March 30, 2026 at 10am.",
    }],
)
```